A caption for a staged HubSpot social post can run to 2,000 characters at most, and any attached image has to be reachable at a public URL. Designs exported from Canva meet the second condition, since a Canva export URL (for a PNG, for instance) is accepted. The caption limit applies to the `content.body` field and the URL rule to `attachments[].url`, according to the field table in the HubSpot staging reference of Anthropic's canva-creator skill, part of the small-business plugin.